**Q: For the Anthropic-managed Claude option on Google Cloud, where do my project and workspace go, and how do I authenticate from curl?**

Both the project and the workspace ID are part of the URL path on the `claude.googleapis.com` host. Authentication is a bearer token in the `Authorization` header, which `gcloud auth application-default print-access-token` produces. A Claude Messages API call on Google Cloud (Anthropic managed) looks like this:

```bash
curl https://claude.googleapis.com/v1/projects/$ANTHROPIC_GOOGLE_CLOUD_PROJECT/locations/global/workspaces/$ANTHROPIC_GOOGLE_CLOUD_WORKSPACE_ID/invoke/v1/messages \
    -H 'Content-Type: application/json' \
    -H 'anthropic-version: 2026-10-21' \
    -H "Authorization: Bearer $(gcloud auth application-default print-access-token)" \
    --max-time 600 \
    -d '{
          "max_tokens": 1024,
          "messages": [{"content": "Hello, world", "role": "user"}],
          "model": "claude-opus-5-5"
        }'
```

The location segment is `global`, and the path ends in `/invoke/v1/messages`. The API version travels in the `anthropic-version` header, and the unprefixed model ID goes in the request body.